**Q: First week with Go and with Claude Managed Agents. All I want is to tell my session "Review the auth module". Where does that string go?**

It goes in the `Text` field of a text block, nested inside a user message event. In the Anthropic Go SDK, each entry of `BetaSessionEventSendParams.Events` is a union, and you fill in its `OfUserMessage` variant. That variant has a `Content` slice of unions, where `OfText` points to the block holding your string:

```go
_, err := client.Beta.Sessions.Events.Send(ctx, session.ID, anthropic.BetaSessionEventSendParams{
    Events: []anthropic.BetaManagedAgentsEventParamsUnion{{
        OfUserMessage: &anthropic.BetaManagedAgentsUserMessageEventParams{
            Content: []anthropic.BetaManagedAgentsUserMessageEventParamsContentUnion{{
                OfText: &anthropic.BetaManagedAgentsTextBlockParam{
                    Text: "Review the auth module",
                },
            }},
        },
    }},
})
if err != nil {
    panic(err)
}
```

`OfUserMessage` and `OfText` both take pointers, hence the `&`, while `Text` takes the plain string. If you plan to stream the session's events, open the stream before making this call.